`{"type": "summarize"}` is the value to give the `compaction` parameter when requesting on-demand compaction, the Claude API beta that returns a conversation summary when the application asks. In a request body it looks like this:

```json
"compaction": {"type": "summarize"}
```

It travels with the conversation as it currently stands in `messages`, and the request also needs the `compact-2026-09-04` beta header. The API summarizes all of that request's messages a single time and returns one `compaction` block holding the result.